Following a session from your question to the agent's answer takes three steps in Python with Claude Managed Agents (beta), including when the agent starts workflow runs, which execute programs it wrote to run many agents. Open the stream, send the message second, and read events last, branching on each one's `type`. The opening step is the context manager `client.beta.sessions.events.stream(session_id)`, where `client` is the SDK client.

```python
with client.beta.sessions.events.stream(session_id) as stream:  # open first
    client.beta.sessions.events.send(
        session_id,
        events=[
            {
                "type": "user.message",
                "content": [{"type": "text", "text": "Summarize each report in /reports."}],
            },
        ],
    )
    for event in stream:
        match event.type:
            case "workflow_run.status_ended":
                print(f"Run ended: {event.result.type}")
            case "session.status_terminated":
                break
```